List Plugin Versions, in the Claude Plugins API for Claude Enterprise organizations without HIPAA readiness enabled, can be called with curl:

```bash
curl https://api.anthropic.com/v1/organizations/plugins/$PLUGIN_ID/versions \
    -H 'anthropic-version: 2026-10-21' \
    -H "Authorization: Bearer $ANTHROPIC_API_KEY"
```

`$PLUGIN_ID` holds the Plugin's `plugin_`-prefixed ID. The key is sent as a bearer token and is either an Admin API key with `read:plugins` or `read:org_audit`, or a Compliance Access Key with `read:compliance_org_data` while the Compliance API is enabled.